Years of Amazon Bedrock use left a ticketing company with a relay that understands only Bedrock's InvokeModel requests and checks one long-lived key in `x-api-key`. A developer planned to write a translation layer for the seat-upgrade agent. A self-hosted Claude Managed Agents server can speak that format itself, with these settings:

```yaml
inference:
  provider: gateway
  gateway:
    url: "https://llm-gateway.example.com/v1/model/{model}/invoke"
    format: bedrock-invoke
    model_map:
      claude-sonnet-5: "us.anthropic.claude-sonnet-5"
  credentials:
    supplier: env
    env: { var: LLM_GATEWAY_KEY }
    send_as: { header: x-api-key }
```

`{model}` is where the model ID goes, and `model_map` gives the ID that the relay expects for `claude-sonnet-5`. The server refuses models that lack an entry. The key itself never appears in the settings: it sits in an environment variable, and `env` names that variable, here `LLM_GATEWAY_KEY`. `send_as` selects the header that carries it.